An address such as `example.com` reaches a browser driver without a scheme if that is how the model typed it, and the driver should put `https://` in front. Addresses beginning with `file:`, `data:`, `view-source:`, `javascript:` or any other scheme you don't mean to open should be refused. The value can also be the plain word `reload`, `back` or `forward`. All of this arrives in `input.url` of the `navigate` member in `browser_toolset_20260801`, the beta browser toolset of the Anthropic TypeScript SDK. Keep the driver's interpretation identical to the one your `urlPolicy` address check applies.